PowerShell users who want completion for the Claude API's `ant` CLI in every session append the generated script to their profile with `ant '@completion' pwsh >> $PROFILE`. Loading it directly is done by piping the script through two cmdlets:

```powershell
ant '@completion' pwsh | Out-String | Invoke-Expression
```

Both forms share two details: the shell argument is `pwsh`, and the generator name appears in quotes as `'@completion'`.